**Q: I read that Anthropic's email updates are on by default for Claude Enterprise organizations, but ours is off and nobody here remembers touching it. Why?**

A likely explanation is an earlier request from your organization. "Email updates from Anthropic" is on by default, but it may already be off if your organization asked Anthropic to stop emailing its members before this setting existed.

You aren't locked into that state. An Owner or Primary Owner can turn the switch on, which lets Anthropic send members emails about new features, tips, and occasional offers, or can leave it off. While it remains off, members cannot restart these emails on their own.